Jonas is testing an admin script that removes a leftover group from his company's Claude Enterprise organization. One run ends with HTTP 403, and his error handling, written only for 400 responses, crashes on it.

The script uses the Delete RBAC Group endpoint of the Claude API, `DELETE /v1/organizations/rbac_groups/{rbac_group_id}`, which only Claude Enterprise organizations have access to. Among its specific errors, one comes with status 403: `sandbox_egress_restricted`. The code is found in the response body, as the value of `error.details.error_code`.

Since the endpoint may also answer with the Claude API's general HTTP errors, Jonas does not infer the code from the status number. He extends the handler to parse the body on a 403, compare `error.details.error_code` with `sandbox_egress_restricted`, and report that code when it matches. Other failures go to a generic branch.